**Which plugins should a security inventory flag for review?**

*Claude Enterprise Plugins API. Is flagging failed scans enough, or do warnings matter?*

Flag a plugin when any one of these is true:

- `reach` is `remote`, for example because it declares an MCP server or a CLI.
- `content_scan.assessment` is `warn`, `fail`, or `unknown`.
- `content_scan.status` is `errored`. Such a scan has no `assessment`, so it needs this separate test.

Warnings do matter. A version whose scan failed can be allowed in claude.ai, and the API can then report that scan as `warn`, with nothing in the response showing it was allowed. Drop `warn` from your tests only if you accept every failed scan that gets allowed there.